**Lab exercise: hand a tool result to Claude Opus 5.6 and inspect what comes back**

This exercise uses the Python SDK and the Messages API to observe interleaved thinking, the reasoning that can follow a tool result.

**Part 1.** Build a three-message history: the question, Claude's first response with a `tool_use` block, and a user message with a `tool_result` block. The `tool_use_id` of the result must equal the `id` of the call.

```python
client = anthropic.Anthropic()
call_id = "toolu_01D7FLrfh4GYq7yT1ULFeyMV"

response = client.messages.create(
    model="claude-opus-5-6",
    max_tokens=16000,
    thinking={"type": "adaptive", "display": "summarized"},
    tools=[{
        "name": "get_record",
        "description": "Get a product or supplier record by ID.",
        "input_schema": {
            "type": "object",
            "properties": {"id": {"type": "string"}},
            "required": ["id"],
        },
    }],
    messages=[
        {"role": "user",
         "content": "Will product MUG-7 sell out before a reorder lands?"},
        {"role": "assistant", "content": [
            {"type": "tool_use", "id": call_id,
             "name": "get_record", "input": {"id": "MUG-7"}}]},
        {"role": "user", "content": [
            {"type": "tool_result", "tool_use_id": call_id,
             "content": "stock: 140, sales by week: 20, 35, 61, "
                        "suppliers: SUP-2, SUP-5"}]},
    ],
)
```

The `"summarized"` display setting makes the thinking readable.

**Part 2.** Branch on each block's type. The guard on the first case skips thinking blocks that hold no text.

```python
for block in response.content:
    match block.type:
        case "thinking" if block.thinking:
            print(f"Thinking: {block.thinking}")
        case "tool_use":
            print(f"Tool call: {block.name}")
        case "text":
            print(block.text)
```

Look at the first line printed. The response can open with thinking about the stock figures, although it does not have to.

**Part 3.** If the response holds another tool call, continue the loop. Add the entire response as the next assistant message, thinking blocks included, and follow it with the new `tool_result`. Read the thinking blocks in every response of the loop, since reasoning can appear after any result.